**Previously marked `cache_control` blocks in a Claude multi-turn conversation**

`cache_control` marks a content block as a cache breakpoint in the Claude Messages API. Once a block has carried the marker on one turn of a conversation, later requests can send that block without it. The cached content stays usable: any request that arrives within 5 minutes, the default cache lifetime, reads those blocks from the prompt cache and refreshes their lifetime as it does so. Among the messages, only the newest final block needs the marker each turn.